A Claude Enterprise organization that had been waiting for the beta label to come off before adopting a feature had one fewer to wait for on October 20, 2026. On that date, Anthropic announced the end of beta status for inference hooks, and it stated the change specifically for Claude Enterprise organizations.